**Q: I switched my Claude API app from Claude Opus 5.5 to Claude Opus 5.6 and kept `max_tokens` at 4,096. Now compaction often gives me no summary at all on long chats. What changed?**

The summaries got longer. In Anthropic's testing of compaction, the beta feature that summarizes a conversation, Claude Opus 5.6 wrote longer summaries than Claude Opus 5.5. With `max_tokens` set to 4,096, it often returned no summary for a long conversation, which is what you're seeing. Raise the limit to at least 16,000. If you run at `xhigh` or `max` effort, use at least 64,000 and stream the response.